The `audience` argument of `fetch_svid`, in the Python `spiffe` library, takes a set of strings and determines which audiences the JWT-SVID lists. A JWT-SVID is the short-lived identity token from Idira Secure Workload Access (SWA). For the Claude API, the set should have a single member:

```python
AUDIENCE = "https://api.anthropic.com"
jwt_source = JwtSource()
svid = jwt_source.fetch_svid(audience={AUDIENCE})
```

Adding a second service's audience to the same token is a hazard, because that service could then present the token to Anthropic.